**Briefing: SonarQube Agent Plugins**

SonarQube Agent Plugins is a plugin in the Claude marketplace. Its listing describes its purpose as bringing SonarQube code quality and security analysis into Claude Code, and the listing links to the plugin's source.

According to the listing, the plugin supplies three components:

1. **Namespaced slash commands.** A slash command is one that a user types with a leading slash. The commands in this plugin are namespaced, meaning they are grouped under a shared name.
2. **A guided skill for setup.** The skill leads the user through setting up the SonarQube CLI, which is the command-line interface for SonarQube.
3. **A startup check.** This check looks at the CLI wiring, that is, how the SonarQube CLI is connected.

Two further pieces of the integration arrive by a different route. The listing states: "MCP server registration and secrets-scanning hooks are installed by the SonarQube CLI as part of setup." MCP stands for Model Context Protocol. The SonarQube CLI is therefore the tool that registers the MCP server and adds the hooks that scan for secrets, and it does both during setup.

The SonarQube CLI runs through most of this description. The guided skill exists to set it up, the startup check examines its wiring, and the CLI in turn installs the MCP server registration and the secrets-scanning hooks.